The AI Workflow Builder at n8n moved to a tool-based architecture after generating a workflow's JSON in one shot proved too hard for models. In the new design, Claude adds nodes one at a time, connects them and configures them, each step carried out through a discrete function call. JP van Oosten, Engineering Manager of n8n's AI team, described the process as "much more digestible for the model." The team's prompts later became heavily tailored to Claude Sonnet 4.5.